Cloud environment and self-hosted sandbox are the two environment types in Claude Managed Agents (beta). Both supply a sandbox, meaning an isolated workspace such as a container where the agent runs commands and works on files. They differ in who runs it. In a cloud environment, tools and code execute in a sandbox managed by Anthropic. In a self-hosted sandbox, they execute on your worker, a program that you run on your own infrastructure.